Two tools, `execute` and `search`, make up the tool list of a connector in the Claude marketplace that is meant for searching production logs, investigating reliability and security issues, and getting root causes without leaving Claude. The connector is the one for Sazabi, which describes itself as an AI-native observability and security platform.